The MCP connector is what you use in self-hosted Claude Managed Agents to add a Model Context Protocol (MCP) server's URL to an agent, which gives the agent that server's tools. The URL must use HTTPS. A single exception applies: when the host is a loopback address, HTTPS isn't required.